**A channel type that can't be picked for a Claude Tag pilot**

Limiting Claude Tag to selected Slack channels depends on a channel's own setting beating the off state on the **Slack** page. One type of channel gets its settings from that organization-wide page and nowhere else, so the method has nothing to work with there. That type is the channel shared across workspaces within an Enterprise Grid. An admin on Grid who plans a pilot has to pick a different channel for it.